**Three states of a Message Batch**

A batch of Messages API requests on the Claude API is, at any moment, in progress, canceling or ended. The API spells these states `"in_progress"`, `"canceling"` and `"ended"`, and code that branches on the state of a batch should compare against those exact strings. The value is found on the `MessageBatch` object, the object returned by `POST /v1/messages/batches`, in the field named `processing_status`.